Seven columns describe each unidentified counterparty in a TRES Finance export. Contact Address and Network identify the address, Inflow Txs and Outflow Txs count its transactions, and Inflow USD, Outflow USD and Total USD give its fiat values. The highest Total USD sits at the top, with smaller totals below it. These columns make up the "Address details" tab, which the tres-export-3rd-party-contacts skill of the TRES Finance plugin for Claude Code adds to its XLSX workbook.